**Reasons behind the defaults for `javascript_exec`, `file_upload`, `read_console` and `read_network`**

`javascript_exec` and `file_upload` ship disabled in Claude's browser use tool because they widen what a manipulated page could make Claude do. `read_console` and `read_network` ship disabled for two other reasons: some browser automation stacks cannot supply those logs, and the logs widen the page-controlled content that reaches Claude. Enable any of them through `configs`, and only if your executor implements the member and the task needs it.

```json
{
  "type": "browser_toolset_20260801",
  "configs": { "file_upload": { "enabled": true } }
}
```